**Q: I maintain an MCP extension. If a change only needs maintainer approval, I can approve my own PR, right?**

No. SEP-3392, the Model Context Protocol's Extension Lifecycle process (created 2026-09-25), gives "Extension Maintainer approval" a precise meaning: the pull request is approved by at least one Extension Maintainer other than the person who authored it. An Extension Maintainer is someone listed in the extension repository's `MAINTAINERS.md`. If you wrote the pull request, a different Extension Maintainer has to approve it. One such approval meets the definition. Extension Maintainers also SHOULD coordinate their changes through the Working Group or Interest Group associated with the extension and follow that group's decision-making process.